**`state/denied` in openshell-policy**

`state/denied/<profile>/<session>.jsonl` is where the openshell-policy reference (anthropics/claude-quickstarts) writes denied decisions, each with its session, profile and agent. The NVIDIA OpenShell gateway holds its own copy only in a memory buffer, which is lost on restart or sandbox deletion, and an agent can push denials out of it with other traffic. The stored lines are a record for people and never evidence. They sit outside `state/ocsf`, so `promote` and `shrink`, the steps that adjust grants, cannot read them. Each is kept unparsed as one JSON string and should be read as partly the agent's text. Filesystem denials are absent because OpenShell does not log them.